# Worked example: a large analysis in Claude Science

Claude Science is Anthropic's app for research work, released in beta on June 30, 2026. According to Anthropic, it gives flexible access to computing resources, and the handling of a large analysis shows what that access involves. Suppose a researcher has a large analysis to run, and her lab operates its own HPC (high-performance computing) cluster.

1. **Claude writes a plan.** For a large analysis in Claude Science, Anthropic says that Claude drafts a plan.
2. **Claude asks permission.** Before it reaches any new resources, Claude asks the researcher. The question comes ahead of the access.
3. **Claude submits the job.** The job goes to compute that the lab already uses. In this researcher's case, that is the lab's own HPC cluster, which Claude Science reaches over SSH (Secure Shell, a protocol for connecting to remote machines).

Change one detail, and suppose the researcher runs her computing through a Modal account instead. The plan and the request for permission stay the same, while the destination differs: Claude Science can submit the job to her Modal account. The cluster over SSH and the Modal account are the two destinations that Anthropic names.

Two other features that Anthropic lists for the app surround this workflow. Claude Science integrates the tools and packages most used by researchers, and the artifacts that it produces are auditable.